A data engineer has started building a Claude Code plugin and wants to add a package of instructions that teaches Claude her team's workflow, but she does not know how to lay one out. The plugin-dev toolkit in Anthropic's GitHub repository anthropics/claude-plugins-official covers this. One of its seven skills is skill-development, version 0.1.0, which gives guidance for creating effective skills for Claude Code plugins.

Its description lists the requests it is meant for: when the user wants to "create a skill", "add a skill to plugin", "write a new skill", "improve skill description" or "organize skill content". It also applies when someone needs guidance on skill structure, progressive disclosure (loading a skill's content in stages) or skill development best practices. The engineer's request to "add a skill to plugin" matches one of those listed phrases word for word.